**Q: We set `CLAUDE_CODE_AUTO_MODE_SERVER` to `0` so that Code sessions don't ask the provider for the Auto mode review. That keeps working after February 2027, right?**

It doesn't. Claude Code's built-in safety check ends on February 16, 2027, at 10 AM Pacific Time (18:00 UTC). After that, sessions in Claude Desktop on 3P with Amazon Bedrock ask your provider for the Auto mode review even if `CLAUDE_CODE_AUTO_MODE_SERVER` is `0`. Each request that asks for the review describes the session, with details such as folder paths and a user name.

If you rely on the variable to stop Code sessions from sending those details, turn off **Allow Auto mode** (`autoModeEnabled`) before the check ends. Auto mode then disappears from the Claude tab and the Code tab once each user quits and reopens the app.